"Rewriting Bun in Rust" was a session on the agenda of Code w/ Claude 2026 Tokyo. Jarred Sumner of Anthropic was scheduled to present it on the Founder stage from 15:30 to 16:00 Japan Standard Time (JST). Its half-hour slot overlapped the start of the closing reception, which the agenda set for 15:45–18:00.